# Skills, plugins and the skills repository in Claude Tag

Claude Tag learns an organization's tools and procedures through skills. A **skill** is a set of instructions that teaches Claude to use one particular tool or to follow one particular process. One skill might explain which Datadog endpoints answer which questions, and another might hold the organization's incident-response runbook. Claude Tag skills are written in the same format that Claude Code uses. A **plugin** packages one or more skills together.

An organization can supply skills in two ways. The console accepts uploads one skill at a time. The alternative is to keep the skills in a git repository with auto-sync turned on and to give Claude write access to it. With that access, Claude can take what it learns while working in channels and open pull requests that improve its own skills. A person reviews each one, and after the merge every channel picks up the update.

The repository takes more setup than uploading, and it returns three things. Claude is able to propose changes. Each change passes through version control and code review. The same skills can also be attached to several bundles, the groupings of repositories and plugins that admins manage under **Claude's access**, without a second upload.

Claude's proposals arrive as ordinary pull requests against the skills repository. They are opened under the Claude GitHub App identity and link back to the thread that prompted them. A person approves, edits, closes or merges them as with any contributor's work: Claude opens the pull request and a person merges it. Admins who want a person's approval enforced before a change reaches the default branch can require a second approval on Claude's pull requests.